A startup founder tells Claude Code, "pull our transactions," and says nothing about the period or the currency. The `tres-report-create` skill in the TRES Finance plugin makes clarifying the scope mandatory before any export is triggered, so some things get settled first.

The report type is required. If the report needs a date range and none was given, the skill tells Claude to ask, so for a Transaction Ledger the founder is asked for the period. Currency defaults to `"usd"` unless he says otherwise. An analysis goal is needed only if he wants the data analyzed rather than just the file; in that case it defaults to a general summary of totals, top items and trends. The skill then has Claude confirm briefly, for example: *"I'll generate a Transaction Ledger for Q1 2025 as CSV. Starting now."*